**Getting an embedded Zoom meeting to work for the most users**

Broad compatibility in a browser-based Zoom meeting rests on four practices. Desktop users are best served by Chrome or Edge. HD features need the headers for SharedArrayBuffer (COOP/COEP) turned on. Mobile users are accounted for by testing on iOS Safari. Where a feature is unsupported, the app should show fallback messaging. This advice applies to the Zoom Meeting SDK for Web and comes from the browser-support reference of the partner-built Zoom plugin for Claude.